# Isolating a change: three rules from the single-agent-loop skill

Anthropic's single-agent-loop skill (part of the single-agent-loop-kit repository) guides Claude through merging subagents, folding them into skills, or calling them as tools, with an eval before and after each change. A before-and-after score is only useful when it can be traced to one cause, and three of the skill's standing rules bear on that.

The first limits every eval run to one change. The reasoning is stated directly: "If two things change at once, nobody can say which one moved the score."

The second rule concerns what gets scored, which must be the system the team would actually keep. In the variant under test, no model is offered the old path. It is removed from every prompt, tool list and list of targets that names it, whether that belongs to the main agent or to another subagent. The old code and prompt files remain in the repository, unused, so that reverting takes one step. They are deleted only after the person says keep, and the deletion must alter nothing a model sees. If it would alter something, the deletion is treated as a separate change with a variant of its own.

The third rule is about the main agent. According to the skill, an edit to its prompt or tool list reaches every task, including tasks that have nothing to do with the subagent being changed. Each sentence and each tool definition is paid for on every call, and any of them can shift how unrelated tasks are routed. For that reason Claude is told to keep those edits as small as the change allows and to write down in `change.md` exactly what was edited there.